To install a plugin from Anthropic's official catalog while working in a Claude Code session, add the marketplace name after an `@` sign in the install command. For the `commit-commands` plugin, type:

```
/plugin install commit-commands@claude-plugins-official
```

The part after `@` tells Claude Code which marketplace, meaning which plugin catalog, the plugin comes from. Here that is `claude-plugins-official`, the official marketplace, which lives in the GitHub repository `anthropics/claude-plugins-official`.